`claude_file_` is a prefix that doesn't identify one array in the Claude Compliance API. The documented example response of Get chat messages, the endpoint that returns a Claude Enterprise chat's messages, shows it in two places:

| Message role | Array | ID | File |
|---|---|---|---|
| `user` | `files` | `claude_file_01UaT9wBcDfGhJkLmNpQrSv7` | PDF |
| `assistant` | `generated_files` | `claude_gen_file_01TbR8wAcCeFhJkLnPqStUvX` | CSV |
| `assistant` | `generated_files` | `claude_file_01Qm7RzKdTgWnYbVx3HcLpE5` | XLSX |

Downloads should therefore be routed by the array that listed the ID.